Does one signature reach every linked account? A developer at a subtitle-and-dubbing studio platform asks this after seeing that the company's Claude organizations, one on the Claude API and one on a cloud platform, are linked in Anthropic's Verification Portal.

Linking isn't sufficient. The **Platform Zero Data Retention terms**, which a company accepts to get Anthropic's eligibility list for zero data retention, are accepted once in a Claude API organization. That acceptance extends to a linked organization only under two conditions: the organization is set to **Customer use**, and it isn't HIPAA-ready. An organization that misses either condition isn't covered.

For the organization on the cloud platform, the company asks its Anthropic account team to check the **Customer use** setting rather than assuming that it's right.